**`web_fetch` checks redirect targets**

`web_fetch` in Claude Managed Agents (beta header `managed-agents-2026-04-01`) tests more than the URL that the agent asks for. When the organization has set allowed or blocked domains for web fetch on the Claude Console's Capabilities page, the requested URL must pass the organization's list and the agent's per-tool lists, and any URL that a redirect leads to must pass them as well. A call for a URL that any list excludes gives the agent an error result.